Dmitri has one afternoon to slim down the Claude Code plugin his design-system team distributes, and he isn't sure which number deserves the effort. He had planned to cut the long instructions inside each skill.

The better target is the always-on figure, which `claude plugin details <plugin-name>` prints when run in the shell against a loaded plugin:

```text
Projected token cost
  Always-on:   ~146 tok   added to every session
```

This estimate covers the tokens contributed by the names of the plugin's skills, agents and commands, plus their `description` and `when_to_use` frontmatter. Those tokens are added to every session where the plugin is enabled, whether or not anything runs. A skill's body loads only when that skill runs, but every user carries the always-on cost, so that is the number Dmitri should reduce.